The reverse proxy in front of a moving company's quote assistant forwards only an allowlist of headers. An engineer added `X-Webhook-Signature` to that list, assuming that Claude Managed Agents signs its notifications that way, and now nothing verifies.

That header is not the wire format. Every Managed Agents webhook delivery is HMAC-signed and carries three headers:

- `webhook-id`
- `webhook-timestamp`
- `webhook-signature`

All three should reach the application untouched. Verification code written against a single `X-Webhook-Signature` header does not match what Anthropic sends. The application should hand the headers and raw body to the SDK method in the beta namespace, shown here in Python with Flask:

```python
event = client.beta.webhooks.unwrap(
    request.get_data(as_text=True),
    headers=dict(request.headers),
)
```

The call verifies the signature, rejects payloads more than about 5 minutes old, and returns the parsed event.